**Matching a thinking behavior to its type name in the Claude API**

A caller who wants to set `budget_tokens` for extended thinking needs the type `enabled`, while leaving the model to decide whether and how much to think is `adaptive`. Two types switch thinking off. One is `disabled`. The other, `between_tools`, returns any short progress updates written between tool calls as thinking blocks. Which of the four a particular model accepts is reported by the Claude Models API (`GET /v1/models`) in `capabilities.thinking.types`.